A freelance web designer sees a promising add-on while browsing inside Claude Code and assumes that anything appearing in Anthropic's catalog is guaranteed to behave and to stay the same. She is about to install it without reading further.

The README of anthropics/claude-plugins-official, the repository behind the `claude-plugins-official` marketplace, warns against that assumption: "Make sure you trust a plugin before installing, updating, or using it." The reason it gives is that Anthropic does not control what MCP servers, files, or other software are included in plugins, and cannot verify that they will work as intended or that they won't change. The warning names three moments, so an update calls for the same trust as a first install. For more information, the README directs users to each plugin's homepage, which is where the designer should look before deciding.